Capacity planning for a sports-commentary generator leads its developer to a frightening estimate. The service calls the Claude Messages API all through match days, and he assumes that the audit trail of Anthropic's access will grow by a row whenever any Anthropic system touches a request.

Access Transparency on Claude Platform, available to eligible customers, records people. Anthropic's internal tooling that can reach covered content is instrumented to emit an event on each human view, and it appears as an `anthropic_access` activity in the Compliance API Activity Feed. Anthropic's automated safety systems run in a secured pipeline with no interactive human access, and they generate no `anthropic_access` events.

His estimate should follow human views and leave request volume out. One exception belongs in the plan: automated processing can initiate a `cmek_preserve` preservation record, the only event it can initiate.